Students on a tutoring app chat with Claude for hours, and the longest sessions keep running out of room. The developer's workaround is a script that periodically asks for a recap and swaps it in for the old messages.

Server-side compaction on the Claude API does this job. It automatically summarizes earlier parts of the conversation on the server, so the exchange can continue past the context window limit. The context window holds the conversation history plus Claude's new output, and it fills as every user message and reply accumulates. When conversations regularly approach that limit, as these tutoring sessions do, compaction is the feature to use; it is the primary context management strategy for long-running conversations and agentic workflows. Compaction is in beta and is available for Claude 4.6 and later models and Claude Mythos Preview.